**I figured revoking an old CA was harmless housekeeping. Our Claude Enterprise MCP tunnel setup failed with `maximum of 2 non-archived certificates`, so can I have either one revoked?**

No, pick carefully. The moment a CA (certificate authority) is revoked, requests fail on every install that still uses it, and they keep failing until an Owner adds it again or you replace it. Work in this order:

1. With an Owner, revoke a certificate that is unused. That makes room for the new CA.
2. Run setup again. If you already removed the install whose setup failed, add the cluster or the host again instead.
3. Test the tunnel with a tool call to confirm the fix.